**Q: I want a $25 cap, so I sent `"amount": "25.00"` and got a 400. What format does it want?**

It wants cents. In a Claude Managed Agents (beta) session budget, `max_list_cost.amount` is a whole number of US cents written as a string with no leading zeros, so $25 is `"2500"`. With the Python SDK:

```python
session = client.beta.sessions.create(
    agent=agent.id,
    environment_id=environment.id,
    budget={
        "type": "limit",
        "max_list_cost": {"amount": "2500", "currency": "USD"},
    },
)
```

A budget request gets a 400 error when `amount` isn't a whole number of cents (as with `"25.00"`), when it's zero or negative, or when `currency` is anything other than `USD`. Dropping the decimals to `"25"` would give you a 25-cent cap.